The maintainer of an open-source changelog generator lets users point the tool at any platform that serves Claude. A planned `--dry-run` flag would print the prompt's size without generating text, and the maintainer expects to need a model allowlist for every platform.

Token counting does the measuring, returning an estimate of input tokens before a message is sent, and only one allowlist is required. These platforms support it for the Messages API on all models:

* Claude API
* Amazon Bedrock
* Claude Platform on AWS
* Claude Models on Google Cloud (Anthropic managed)
* Claude Models on Google Cloud (Google managed)
* Microsoft Foundry

Amazon Bedrock (bedrock-runtime) is the lone exception. There, counting goes through Amazon Bedrock's `CountTokens` API and covers just Claude Haiku 4.5, Claude Sonnet 4.6, Claude Opus 4.5 and Claude Opus 4.6. The flag should report "unsupported" for other models on bedrock-runtime.